**Q: Reviewing a Zoom UI Toolkit config. My understanding is that `VIDEO_SDK_JWT` doesn't belong with the standard `.env` keys because the backend produces it at runtime. Correct?**

Yes. The UI Toolkit reference in the Zoom plugin, a partner-built Claude plugin in Anthropic's knowledge-work-plugins repository, lists `VIDEO_SDK_JWT` under runtime-only values. It stands apart from the three standard `.env` keys, which are `ZOOM_VIDEO_SDK_KEY`, `ZOOM_VIDEO_SDK_SECRET` and `ZOOM_UI_TOOLKIT_BASE_URL`.

The reference's instruction for this token is: "Generate server-side and return short-lived tokens to the browser." Your server therefore creates the token, and the browser receives only a short-lived one. The Video SDK secret, which is used for server-side token/signature generation, stays off the client.